Did a text project document get deleted? After the Claude Compliance API returns a 404 such as `No project document found with the provided id.`, check whether the document still appears among the project's current attachments. Absence from that list means deletion. The endpoint that provides the list is:

```text
GET /v1/compliance/apps/projects/{project_id}/attachments
```